**The conversation stops, yet no summary arrives**

An interactive fiction game runs each story on a Claude API message thread with threshold compaction (beta, the `compact_20260112` edit), which summarizes history at a token trigger. Its code treats `stop_reason == "compaction"` as proof of a usable summary. Occasionally the summary is empty, and once the code missed the event entirely.

On a thread, the API stops at the trigger even when it writes no summary. The `compaction` block then has `content` set to `null`. The `stop_reason` is `"compaction"`, or `"refusal"` if safeguards blocked the summary. Testing `stop_reason` alone misreads both cases, so search for the block and inspect it. In Python:

```python
block = next((b for b in response.content if b.type == "compaction"), None)
no_summary = block is not None and block.content is None
```

The API stores nothing from the request that reached the trigger, so the player's latest move must come from the game's own copy of the messages.